A corporate trainer spends hours deciding how a live class should be structured before building a single slide, and her manager wants a sounding board for a new plan. Both needs match uses reported in Anthropic's case study on Section, an AI workforce transformation company. Section's education team uses Claude to develop the framework and flow of presentation decks for the live lectures in Section bootcamp programs. Section's leadership team uses Claude as a strategic thought partner, getting feedback on new initiatives and strategic plans. The trainer's parallel is deck structure for live teaching, and her manager's is feedback on plans.